# Claude Tag: questions from a new user

Claude Tag is the product that lets people work with Claude in Slack. It's available on Team and Enterprise plans on Anthropic's first-party service.

**Does Claude Tag run on my laptop?**

No. Tasks run in an ephemeral sandbox, meaning a temporary environment that isn't on your computer. A sandbox is created at the start of a conversation and contains whatever code or files Claude is handling.

**How long does the sandbox last?**

It's discarded when the conversation goes idle.

**I want help with my own files. Is this the right product?**

Cowork or Claude Code is the match for personal work on your own files. Claude Tag is the choice when a team is working together in shared Slack channels.

**I have connectors on my claude.ai account. Can Claude use them in a channel?**

Yes, for requests that you make yourself, after you allow it. Those personal connectors are distinct from the Claude Tag connectors, which an Owner or a Claude Tag admin configures for the organization's Slack.

**Do my personal connectors become part of the channel's configuration?**

No. They remain separate from what admins have set up.

**I haven't connected a Claude account. Who pays if I send Claude a one-to-one DM?**

The organization can be billed for it, though that arrangement lasts for a limited time. A member who has connected an account is treated differently: the DM runs on that account and bills to that member's seat.